When the nightly menu update fails at a restaurant group, the operations lead wants four answers quickly: what the error probably means, how to undo the change, whom to contact, and whether this has happened before. The template of the `/runbook` skill in Anthropic's Operations plugin closes with four sections for these questions. Three of them are tables with these column headings:

```markdown
| Symptom | Likely Cause | Fix |
| Situation | Contact | Method |
| Date | Run By | Notes |
```

The first belongs to Troubleshooting and records what you see, why, and what to do. The second belongs to Escalation and records when to escalate, who to contact, and how to reach them. The third belongs to History and logs the date, the person, and any issues or observations. Rollback, which sits between Troubleshooting and Escalation, describes how to undo the procedure if something goes wrong.